The Anthropic Terraform provider (beta) has two general prerequisites: Terraform 1.11 or later, and the `ant` CLI, the command-line tool used for commands such as `ant auth login`. A third requirement depends on what the configuration manages. If it includes Managed Agents resources, such as agents and environments, the organization must have access to Claude Managed Agents.